**Recording tool use and mod file writes in Claude Code**

An organization can get debug log lines such as `audit tool.call Bash` and `audit fs.write by reader "/tmp/notes.md"`. Since the writing mod chooses the path, quoting it after the mod's name stops it from imitating a different field. A prepended policy mod sits ahead of users' mods (code-running plugins), so the entries reflect the unaltered request. These two JavaScript hooks, on `tool.call` and `fs.write`, produce the lines and change nothing:

```javascript
export function register(on) {
  on('tool.call', async ($, e, next) => {
    $.ui.log('audit tool.call ' + e.tool, { to: 'debug' })
    return next(e)
  })
  on('fs.write', async ($, e, next) => {
    $.ui.log('audit fs.write by ' + next.origin.plugin + ' ' + JSON.stringify(e.path), { to: 'debug' })
    return next(e)
  })
}
```